A fallback retry fails when the refused Claude request continues a message thread. You can meet this failure without ever opting into threads, since the SDK tool runner relies on them unless configured otherwise. The component that attempts the retry is client-side fallback, SDK middleware in beta on the Messages API that resends refused requests to other models. When pairing it with the tool runner, apply the Message threads fix from the client-side fallback reference.